SPIRE's JWT-SVID identity tokens last 5 minutes under the built-in default, so a long-running service cannot keep presenting the one it had at startup. The Anthropic SDK handles this for Claude API workloads by obtaining the SVID anew each time it exchanges it for an access token. When the application supplies a token provider, the SDK calls it first and receives an unexpired SVID. When spiffe-helper maintains a file instead, the latest rotated SVID is read again from the location set in `ANTHROPIC_IDENTITY_TOKEN_FILE`.